Vault credential replacement in Claude Managed Agents (beta) is work for your own machine, CI or servers, as is any call that saves a vault credential. From a `limited` sandbox, do not archive or delete a vault or a vault credential in order to replace it. A successful archive or delete call means the old vault credential can't be used again, and that remains true even if the call that saves its replacement goes on to fail.